# Worked example: reading the claims in a Claude Tag identity token

Suppose your authorization server at `https://auth.example.com` is connected to Claude Tag, with that address entered as its **Issuer URL**. Claude presents an identity token, based on the Workload Authorization Grant draft specification, and your server must decide whether to issue an access token. Four of the decoded claims look like this, with placeholders for the IDs:

```json
{
  "iss": "https://identity.anthropic.com/agents",
  "aud": ["https://auth.example.com"],
  "sub": "wimse://identity.anthropic.com/org/<your organization ID>/agent/<agent ID>",
  "tenant": "<your organization ID>"
}
```

Start with the issuer. It has to equal `https://identity.anthropic.com/agents` character for character, and its OpenID Connect discovery document lives at `https://identity.anthropic.com/agents/.well-known/openid-configuration`.

Next comes `aud`, which is an array holding one element. Compare the element with the value copied from the console's **Audience** row. A different address on `auth.example.com` is not a match and should be refused.

The `sub` claim is where the token names both your organization and the agent, meaning Claude's identity in one Slack channel. It always begins with the subject prefix `wimse://identity.anthropic.com/org/<your organization ID>/agent/` and ends with a single agent's ID. To learn which subject belongs to a given channel, copy the full subject from that channel's **Advanced** tab. Don't treat the agent ID as permanent: it changes, for example when a Slack channel is deleted and recreated.

Finally, `tenant` repeats the organization ID, the same string found between `/org/` and `/agent/` in the prefix. The console lists it under **Tenant ID for tokens**.